Monthly API credits are the Claude API credits included with Claude Max, Ultra and Team plans and claimed by linking a Claude Console organization to the plan. They also work alongside invoicing. If the organization is invoiced through Anthropic sales, its usage beyond the monthly credits is billed as usual, so the credits leave the billing of that additional usage unchanged.